**Real-time help from other Claude developers**

A developer who wants help in real time, a place to show a project, or an active discussion about building with Claude can find all three in one online space. Anthropic says that the discussions there involve thousands of developers. That space, one of the Claude Community's online venues for connecting with other builders, is the Claude Discord.